**Writing IPv6 firewall rules for Claude**

When you write IPv6 rules for Anthropic traffic, there is one listed range to enter, and it belongs in the rules for connections leaving your network toward the Claude API, Claude Console or claude.ai. For requests that Anthropic sends to you, the listed ranges are the IPv4 blocks `153.61.208.0/20` and `160.79.104.0/21`. The IPv6 entry is Anthropic's inbound range:

```text
2607:6bc0::/48
```

It plays no part in API requests made on Claude Models on Google Cloud (Anthropic managed) or Claude Platform on AWS.